At a robotics startup, engineers run Claude Code and Cowork on their own laptops. A platform developer is building a searchable library of those past sessions with Anthropic's Compliance API and needs to know how long the records last.

The Compliance API calls these records local session transcripts: transcripts of sessions that take place on users' machines, in apps such as Cowork and Claude Code. Their default storage period is 6 years.

That default can be replaced. If the organization sets a finite custom conversation retention period, local session transcripts are stored for that period instead. The setting is the one that also governs claude.ai content, on the **Data and privacy** page under **Organization settings**.

Two conditions change the picture. Local sessions with zero data retention (ZDR) in effect are not captured, and organizations with HIPAA readiness enabled have transcripts stored for 30 days.